# Airfield Directory: a flight-planning plugin for Claude

Airfield Directory is a plugin in the Claude marketplace aimed at general aviation (GA) pilots. Its subject matter is airfields: reports about them, the fees they charge, and related aviation data. The marketplace listing calls it "Your AI co-pilot for flight planning."

The scale the listing claims is more than 40,000 airfields around the world. A pilot can look one up by its name, by the city it serves, or by its ICAO code, the identifier assigned to an airfield under the International Civil Aviation Organization's scheme. Geo searches, which find airfields by location, are also offered.

Access is open. The listing states that Airfield Directory is free, public, and needs no account. The plugin is added through the "Add to Claude" link on its marketplace page.

Once added, the plugin gives Claude six tools:

- `taxonomy_list`
- `airfield_search`
- `airfield_list_by_h3`
- `airfield_get`
- `airfield_weather_get`
- `airfield_webcam_image`

Four of these names begin with `airfield_` followed by an action such as search, list or get, one concerns webcam images, and `taxonomy_list` is the only tool whose name does not begin with `airfield_`.